# Questions and Answers: JSON Schemas for Claude Tools on Amazon Bedrock

**Is JSON Schema a format designed for AI tools?**
No. It has been around for years as a standard means of validating data. In tool use with Claude, the same standard describes the arguments of a tool function, which is a function in the developer's code that Claude can decide to use.

**What role does the schema play between the code and Claude?**
It works as a contract. When Claude decides to use the tool, the schema ensures that it knows exactly which information to provide and in which format. That clear communication is what makes tool use reliable and effective.

**Does the schema have to be written entirely by hand?**
It does not. A simple route that suits any function has four steps:

1. Write a dictionary of the function's keyword arguments, filled with sample data.
2. Convert that dictionary to JSON.
3. Let an online JSON to JSON Schema converter generate the schema.
4. Add a description to each property.

**Which helper fits which part of the job?**
The online converter handles structure, as it analyzes the sample data and infers the schema from it. Claude can help with wording: when the descriptions for a tool or its properties are hard to write, paste the function into Claude and ask it to draft them.